`zoom_rooms:read:digital_signage_library_contents:admin` and its `:master` counterpart are granular OAuth scopes for reading Zoom Rooms Digital Signage content. The Zoom plugin's granular scopes reference, in anthropics/knowledge-work-plugins, lists them for three endpoints: List Digital Signage content items, Get Digital Signage content item and Get Digital Signage content folder.

```
zoom_rooms:read:digital_signage_library_contents:admin
zoom_rooms:read:digital_signage_library_contents:master
```